The code-modernization plugin's output comparison, described in its 1.0.0 changelog as "comparison that fits real output," can compare floating-point output within a tolerance. That tolerance has to be declared and justified. Any masks and approvals are listed in the result of the comparison. The plugin runs in Claude Code and aims to prove that modernized code behaves like the code it replaced.